While writing a response playbook, an incident responder at a game publisher reaches a practical question. If monitoring software spots something suspicious in the code that an AI assistant runs on a developer's laptop, will the software stop it, or will someone only hear about it?

In the Claude Cowork EDR sensor beta, announced by Anthropic on November 2, 2026, the answer is that the sensor reports and doesn't block. An endpoint detection and response (EDR) sensor runs inside the virtual machine where Claude Cowork runs code on the user's computer. It sends the activity it detects to the tools the security team already uses, but it doesn't block that activity.

The responder writes the playbook accordingly. Detections from the Cowork virtual machine arrive in the team's existing tools, and no step in the playbook assumes that the sensor has halted what it detected.